To find out when SSO seat tier assignment was turned on or off for an organization, query the Claude Compliance API activity feed. The matching entry gives the state after the toggle as a boolean in `enabled` and the earlier state in `previous_enabled`, although that second field may be missing or null. The activity type that holds these values is `org_sso_seat_tier_assignment_toggled`, and this request filters for it:

```
GET /v1/compliance/activities?activity_types[]=org_sso_seat_tier_assignment_toggled
```